**The `ssh_folder` parameter**

`ssh_folder` names a folder on the remote machine in a Claude Desktop SSH link, the `claude://code/new` link that opens the page for a new Claude Code session on an SSH host. It is optional. When present, its value must begin with `/` or `~/`, or be exactly `~`. The link needs Claude Desktop v2.110.0 or later, and the person opening it should check the folder before confirming.

```text
claude://code/new?ssh_host=build.example.com&ssh_folder=/srv/payments
```